Applying a personal-taste preference to a file that a third party requires in a specific format "would be the wrong fix," according to the document format file in Anthropic's Small Business plugin. The file lists three outputs that it intentionally keeps outside the owner's format preference. One is a redline DOCX, a markup format for lawyers that the owner explicitly requests, from `contract-review`. Another is an XLSX serving as a working data appendix, from `report-builder`/`report-pack`. The third covers submissions whose format funder portals decide, from `grant-rfp-writer`.